Two engineers at a board-game publisher disagree in a code review. One named a configuration field after an "enterprise admin" credential, the other insists it is a "compliance" credential, and both are looking at the same secret beginning `sk-ant-api01-`.

Both can be right. On Claude Platform, `sk-ant-api01-` identifies an Enterprise Admin API key, whose scopes (permissions) are the ones selected at creation. When every scope on it belongs to the Compliance API, such as `read:compliance_activities`, the key is also called a Compliance Access Key.

The type to keep separate is the Console Admin API key, prefixed `sk-ant-admin01-`. Nobody picks its scopes. They depend on when it was created: for instance, it gets `read:compliance_activities` only if it was made while the Compliance API was on for the organization. The reviewers can branch their configuration on the prefix.